Which Claude API tool lets information outlast a single conversation? For example, a developer may want details from Monday's session with Claude to be available again on Thursday. Anthropic released a tool in beta on September 29, 2025 that enabled Claude to save information and consult it across conversations, and it stopped requiring a beta header on February 17, 2026. It is called the memory tool.